A theme park's hiring portal invited a new supervisor to its Claude Enterprise (claude.ai) organization with the standard role, and the manager now wants the team-based role before the supervisor has replied. The developer also planned a mailer and a custom expiry timer.

Neither extra is needed. Creating an invite with the Admin API's `POST /v1/organizations/invites` sends the invitation email. The invite reads as `pending` until the recipient accepts, making it `accepted`, or until its `expires_at` time passes, making it `expired`. The server assigns `expires_at`.

A pending invite's role or email address is changed by replacing the invite. The portal withdraws it with `DELETE /v1/organizations/invites/{invite_id}` and creates a new one with the right details. Withdrawal works only while the status is `pending`. Both calls need the `write:members` scope, and assigning the `managed` role also needs `write:rbac_groups`.